Before starting a deep debugging session on a Zoom Video SDK app built with React Native, a developer can run a short preflight checklist. The partner-built Zoom plugin for Claude, in the anthropics/knowledge-work-plugins GitHub repository, supplies one in the file `RUNBOOK.md`, titled "Video SDK React Native 5-Minute Preflight Runbook". Having this file is recommended as an operational convention, but the skill does not require it. The file that serves as the entrypoint to the skill is `SKILL.md`.